A moving company's cluster may have been open to an outsider. The link between Claude and the crew-scheduling server is shut, but other links exist, one of them on older software, and the developer is tempted to cancel any certificate that looks odd.

After a compromised Claude Enterprise MCP tunnel is archived, each tunnel is checked before the response continues when two conditions hold together: a cluster or host could be exposed, and the tunnel's page showed "Use connect tokens for this tunnel" or a **Beta token**.

The older install needs different handling. If a tunnel on a release before 3.0.0 has to be checked, the company asks its Anthropic account team for the check, and it revokes no certificate until then.